When a quiz stays closed in a Claude Academy course where the learner hasn't earned the completion badge yet, too many failed tries isn't the reason, since there's no cap on retakes and past failures carry no penalty. What does close such quizzes is reaching the daily limit on completion badges, which are the credentials issued for passing a course's quizzes. They open again at midnight US Pacific time, and the next attempt is graded from scratch like any other.